To see how much an application is spending on the Claude API, for instance while working within the monthly credits from a Claude Max, Ultra, or Team plan, open `platform.claude.com/spending/cost`. That address is the Claude Console's Cost page. It is separate from the Billing page at `platform.claude.com/spending/billing`, where credits are purchased and auto-reload is turned on.